A data science manager has years of older predictive models in production and is unsure whether adding language models means throwing them out. Cox Communications kept its own. Anthropic's case study of June 29, 2026 says Cox's agents were only as good as the data beneath them, so the team rebuilt that layer as The Cube, an AI-curated data architecture with six layers. Its lower layers reference the classic machine learning the company already has and add new signals and feature stores. Claude enters higher up. Eric Pace, Cox's Head of AI, said the upper layers are "where we inject Claude models behind the scenes to drive insights or intelligence that we couldn't get before." Cox then built data products on The Cube to fix specific problems.